**Reranking with Claude in a RAG pipeline**

Retrieval augmented generation (RAG) answers a question by first fetching documents from a knowledge base and then handing them to Claude as context. The Claude Cookbook guide "Retrieval augmented generation", published July 2, 2024, builds such a system in Python in three levels. Level 3 adds reranking: Claude reassesses the documents returned by vector search and puts them in a new order. The goal is more relevant context, drawing on Claude's understanding of the context and nuances of both the query and the documents.

The method has two stages. Vector retrieval casts a wide net and deliberately returns more documents than the answer needs. An LLM step then narrows that set to the most pertinent ones, with the aim of producing more accurate and contextually appropriate responses. Both stages live in one function:

```python
def retrieve_advanced(
    query: str, db: SummaryIndexedVectorDB, k: int = 3, initial_k: int = 20
) -> tuple[list[dict], str]:
    initial_results = db.search(query, k=initial_k)
    reranked_results = rerank_results(query, initial_results, k=k)
    ...
    return reranked_results, new_context
```

`SummaryIndexedVectorDB` is the guide's vector database class, and `rerank_results` is the function that calls Claude. By default 20 candidates go in and 3 come out, along with a new context string.

In the recorded run, with Claude 3 Haiku generating answers and Claude 3.5 Sonnet judging them, the reranking step was reported to raise accuracy from 78% to 85%. The guide credited the precision gain to showing the LLM fewer documents. It said that Mean Reciprocal Rank (MRR), one of its retrieval metrics, was likely improved by asking Claude to rank documents in order of relevance. Expect different absolute values on current models.